Certain hosts are off limits to every Claude Tag Bundle credential, the kind of secret that Claude Tag adds to a session's requests to an outside service. If a call to the beta Create Bundle Credential endpoint includes such a host, the call fails with a 400 status. Reading `error.details.error_code` in the response body gives the reason as `credential_host_not_allowed`.